A product engineer named Lindiwe wants to ship a feature to real customers using an optional add-on to the Model Context Protocol (MCP). The add-on is not final yet, and she worries about being surprised by silent breakage.

If that MCP extension is at the Beta stage, real usage is welcome. Beta is the middle of the three lifecycle stages, between Experimental and Stable, and an extension reaches it through an Extensions Track SEP, a formal proposal. The protocol is not frozen in Beta: any change is still allowed. Breaking changes, however, are expected to be rare, and they are documented when they happen. Lindiwe can put a Beta extension to real use, provided she watches for the documented breaking changes and updates her implementation when one lands.